The Elicit server, offered as a plugin on the Claude marketplace, is built for life sciences R&D (research and development) workflows. According to its listing, it enables agents to rapidly survey evidence, compare findings across studies and surface key data points without manual literature review. The listing says this accelerates work ranging from target discovery to systematic evidence assessment.